Selecting a Claude model for a support ticket router means balancing cost, accuracy and response time against one another. Cost is what the team spends on classification, accuracy is how often a ticket receives the right label, and response time is how long the Claude API call takes. Claude Haiku 5.5 (`claude-haiku-5-5`), the fastest and most cost-effective current model, suits ticket routing. The larger Sonnet model is an alternative when the categories are numerous, the subject matter calls for deep expertise or the reasoning is complex.